A social work instructor wants her students to understand how many hours of the job go to documentation, and she needs a practitioner-facing voice to quote. Felicia Curcuru, co-founder and CEO of the child welfare technology company Binti, described the problem in Anthropic's case study about Binti's use of Claude:

"Social workers spend hours interviewing a family in person. Then they have to go back to the office and spend 6-8 hours writing their notes and assessment of the interview. Social workers got into this work to work with children and families, but they spend 50% or more of their time doing administrative work."

The instructor can attribute both figures to Curcuru: 6-8 hours in the office for the notes and assessment after an in-person interview, and 50% or more of a social worker's time going to administrative work.